**`resumption_request_changed` and the fields that can change**

`resumption_request_changed` is the error code that enforces the Resumable Messages rules on which request fields may change when a turn is resumed. It arrives in `error.details.error_code` of a 400 `invalid_request_error` when a field, a beta header, the user profile or a block differs from what the resumption token allows, or when `max_tokens` is too low. The fix is to correct the request and send the same token. Resumable Messages is a Claude API beta that uses the header `resumption-2026-10-08`.